**Showing a skill's files without reading them**

Scripts, references and assets that ship with an Agent Skill are meant to load only when the skill's instructions refer to them, at which point the model opens the specific file with its file-read tools. A dedicated activation tool should therefore avoid reading them eagerly, though it can name them alongside the instructions it returns. If the skill directory is large, one option is to cap the number of entries and add a note that the list may be incomplete. This step is called listing bundled resources.